# `context: fork`: what happens at run time

`context: fork` is a frontmatter setting for a Claude Code skill that makes the skill run in a subagent. Four things happen when such a skill runs. Claude Code creates a new isolated context. The subagent receives the skill content as its prompt. The skill's `agent` field determines the execution environment, meaning the model, tools and permissions. Finally, the subagent summarizes its results and returns them to the main conversation once it finishes. The subagent doesn't see the conversation history, so the skill's instructions have to stand on their own.